Two conditions mark the end of a script in programmatic tool calling on the Claude API: every tool call made by Claude's code has its result, and the code has run to completion. The response then reports the printed output in `stdout`, next to `stderr`, `return_code` and `content`:

```json
{
  "type": "code_execution_tool_result",
  "tool_use_id": "srvtoolu_xyz789",
  "content": {
    "type": "code_execution_result",
    "stdout": "Analysis complete. Top 5 customers identified from 847 total records.",
    "stderr": "",
    "return_code": 0,
    "content": []
  }
}
```

With the required code execution tool (`code_execution_20260120` or later), this completion block is `code_execution_tool_result`.